A faster Claude API configuration (one combination of model, effort and thinking) that comes out just over the spending limit per task is not automatically excluded. If the overage is within the noise, the configuration is treated as inside the limit, and the condition "no more than today's cost" gets identical treatment. The figure being judged is the cost per task of the whole configuration. All of this is rule 3 of a measured latency search on an eval.